Each round of a pub-quiz game starts a fresh conversation with a quizmaster agent. When the round ends, the server closes its stream and forgets the ID, on the developer's assumption that hanging up wipes the conversation.

Closing a connection is not deletion in Claude Managed Agents (beta, header `managed-agents-2026-04-01`). A session is a stateful resource, and its transcript persists until the developer deletes it. What ends with the connection is delivery of the live preview events, `event_start` and `event_delta`, which are never persisted. Buffered events such as `agent.message` remain in the history at `GET /v1/sessions/{session_id}/events`.

Managed Agents is not eligible for zero data retention (ZDR); the exception is self-hosted Managed Agents under Legacy ZDR. If the quiz has no use for old rounds, the server should keep each session ID and delete the session explicitly when the round is over.